A test for code that calls the Claude API may need a reply chosen in advance and a way to check what was sent. The beta Anthropic Rust SDK offers both: you queue the reply, make the call, and then read the recorded request as JSON. Here `params` was built with `.max_tokens(1024)`:

```rust
let api = MockHttpClient::new();
api.push_message(Message::mock("Hi!"));
let message = api.client().messages().create(params).await?;
assert_eq!(message.text(), "Hi!");
assert_eq!(api.last_request().json()["max_tokens"], 1024);
```

To get this mock, run `cargo add anthropic --features test-util` and import `anthropic::transport::mock::MockHttpClient`.